An enterprise collaboration architect works at a bank whose Slack workspaces are connected through Slack Enterprise Grid. Part of Claude's instruction text turns out to come from a channel under another workspace, and he wants identifiers he can match against Slack itself.

The Anthropic Terraform provider (public beta) supplies them in the `anthropic_beta_claude_tag_slack_workspace` data source. Its `sources` block names the settings level behind each value. Under `sources.guest_policy` and `sources.instructions`, the `slack_grid_channel` level holds a read-only `slack` block with Slack's own identifiers for the channel under that other workspace:

- `channel_id` is Slack's identifier for the channel, starting with `C` or `G`, such as `C0456EFGH`.
- `workspace_id` is Slack's identifier for the workspace the channel is in, starting with `T`, such as `T0123ABCD`.

The guest-policy path is `sources.guest_policy.slack_grid_channel.slack.channel_id`. Since `sources.instructions` is a list, he looks for the same nesting within its entries.